A hobbyist wiring Claude to a home brewery's temperature probe gets no reading, only a reply saying that a function should be called. The Claude Messages API signals this with `stop_reason: "tool_use"`: Claude is calling a tool that the app needs to run.

Handling it by hand with the Python SDK means walking through the content blocks, where `execute_tool` is the app's own function:

```python
if response.stop_reason == "tool_use":
    for block in response.content:
        if block.type == "tool_use":
            result = execute_tool(block.name, block.input)
            # Return result to Claude for final response
```

The result then goes back to Claude for the final answer. If the request enables Resumable Messages, which are in beta, the tool calls can sit in earlier responses of the turn.

For most implementations the tool runner fits better, since it automatically executes tools, formats results and manages the conversation.